"I thought ____ but I observed ____. Now I think ____." This sentence frame helps below-level students put into words the cognitive conflict between their prior conception and their observation. A differentiated science lesson must keep that clash visible for them instead of smoothing it over. The science reference of the `k12-lesson-differentiation` skill in anthropics/k12-teacher-skills terms it the sensemaking conflict and treats it as non-negotiable under Rule R3.